**We have no sensor historian and our maintenance software isn't hooked up to Claude. Breakdown-diagnosis in Claude for Manufacturing should still be usable, correct?**

Correct. The breakdown-diagnosis skill in Anthropic's Claude for Manufacturing plugin requires no connector, and its compatibility note says it "runs usefully with no sensor data and no connector."

When more is available, the skill uses it. It reads a connector to a CMMS (computerized maintenance management system) for assets, maintenance history and PM (preventive maintenance) plans when one is connected. Limble, added through `custom-connector`, is the worked example. The skill also reads historian sensor exports, photos and manuals from Microsoft 365.